**We'd rather leave effort where it is. Can wording alone get more reasoning out of Claude Opus 5.6 between tool calls?**

Yes, a system prompt instruction is the alternative to raising effort. Add this line:

```text
After each tool result, reflect on what it shows and plan your next step before you act.
```

It encourages more interleaved thinking, the reasoning that Claude does after a tool returns and before it makes the next call or answers. Left to adaptive thinking, Claude Opus 5.6 often skips that step when the next call is obvious. To see the effect in the Messages API, set `display` to `"summarized"` in the `thinking` parameter and read the thinking blocks in each response. Extra rounds are billed as output, then as input for the rest of the turn.